**Where can I see which artifacts my session is monitoring?**

*I've published a few pages today and lost track of which ones Claude Code is listening to for comments. Is there a list?*

Run this in the session:

```text
/tasks
```

It shows the artifacts (pages published from Claude Code to claude.ai) that the session is watching for comments. The watches that Claude Code began by itself aren't shown one per line at first. They are collected under a row called **System tasks**; press `Enter` on that row to list them.

Claude Code starts such a watch after a session publishes an artifact, on v2.1.228 or later. The same `/tasks` view is where you can stop a task to end Claude's replies on one artifact.